# Design note: a session monitor for agents built on the Claude Agent SDK

**Goal.** A small component logs what happens to an agent session, separately from the code that displays Claude's answers. It reads the message stream that the Claude Agent SDK yields while the agent loop runs.

**Primary input.** Lifecycle events arrive as `SystemMessage`, and the `subtype` field selects the action:

- On `"init"`, the monitor stores the session metadata for the run.
- On `"compact_boundary"`, it records that compaction has taken place.
- On `"informational"`, it copies the loop's plain-text status banner into the log.
- On `"worker_shutting_down"`, it notes that either the host is exiting or Remote Control has disconnected.

**Ordering decision.** The monitor must accept messages before it has any session metadata. A `SessionStart` or `Setup` hook that runs during startup produces hook lifecycle messages, and these precede `init`. The monitor therefore holds early entries and attaches the metadata once `init` arrives.

**Language difference.** A TypeScript implementation cannot type all four events as `SDKSystemMessage`. Apart from `"init"`, every one of these subtypes is a distinct member of the `SDKMessage` union, so the handler takes `SDKMessage` as its input.

**Optional input.** The Python and TypeScript SDKs both emit observability events beyond the five core message types (`SystemMessage`, `AssistantMessage`, `UserMessage`, `StreamEvent` and `ResultMessage`). Rate-limit status and task notifications are examples. Driving the agent loop does not depend on them, so the monitor may log them while the main application ignores them. Because such messages share the stream, the monitor passes over a type it does not handle and keeps iterating.